"Which parameter makes the summary non-blocking?" asks a developer whose ski-rental assistant already shrinks long chats with the Claude API's compaction loop. She expects to rewrite the request, the response parsing and the error handling.

None of them changes. Background compaction (beta, enabled with `compact-2026-09-04` on select models) sends the same compaction request as the loop and receives the same compaction block, which holds the summary. The rules for continuing from the summary, and for handling a missing summary or an error, carry over unchanged.

The concurrency is the application's own. It starts the request with whatever tool its language offers, such as `ThreadPoolExecutor` in Python, and moves to the next turn without waiting. Two things differ from the loop: the chat proceeds on its full history during the request, and the swap waits for the block.